`aws-external-anthropic:ProcessEnvironmentWork` covers five routes under a Claude Managed Agents environment on Claude Platform on AWS:

```text
GET  /v1/environments/{id}/work/poll
POST /v1/environments/{id}/work/{work_id}
POST /v1/environments/{id}/work/{work_id}/ack
POST /v1/environments/{id}/work/{work_id}/heartbeat
POST /v1/environments/{id}/work/{work_id}/stop
```

The first route uses the `GET` method, yet the `GetEnvironment` IAM action does not authorize it. The AWS managed policy `AnthropicSelfHostedEnvironmentAccess` includes both `ProcessEnvironmentWork` and `GetEnvironment`. Calls to all five routes are CloudTrail Data events.